Amara, a data analyst who scripts in Python, wants to ask Claude a weather question, have it use her own function to look up the reading, and print only the final answer. She already built `weather_server` with `create_sdk_mcp_server`, an in-process MCP server holding her `get_temperature` custom tool.

The Python Claude Agent SDK runs this through `query`:

```python
import asyncio
from claude_agent_sdk import query, ClaudeAgentOptions, ResultMessage


async def main():
    options = ClaudeAgentOptions(
        mcp_servers={"weather": weather_server},
        allowed_tools=["mcp__weather__get_temperature"],
    )

    async for message in query(
        prompt="What's the temperature in San Francisco?",
        options=options,
    ):
        if isinstance(message, ResultMessage) and message.subtype == "success":
            print(message.result)


asyncio.run(main())
```

`mcp_servers` registers the server under the key `weather`, and `allowed_tools` pre-approves the tool by its fully qualified name, `mcp__{server_name}__{tool_name}`. The loop goes through the messages that `query` yields and prints `message.result` only for a `ResultMessage` whose `subtype` is `"success"`. Claude calls `get_temperature`, and the script prints a one-line answer.